A skill in Claude, meaning a folder of written instructions, can be inspected and refined in the chat where it is being made. To see it, ask: "Show me the markdown instructions you wrote as they would appear if I opened the file." Feedback comes next, such as "Is all of this really necessary? What if we only kept the first rule and nothing else?" Then say "Great, create the skill." If Claude had already saved an earlier version, it should replace it with the revised one.